**Decision Guide: Handling Color in an algorithmic-art Artifact**

Claude faces several color choices when it builds an interactive p5.js artifact under the algorithmic-art skill, part of Anthropic's anthropics/skills repository. The questions below follow the skill's instructions.

**Is the color part of the interface or part of the art?**
Interface styling keeps Anthropic branding. The skill applies that requirement to the UI only, so the artwork's own colors are free of it.

**How should the artwork's palette be chosen?**
One of the skill's craftsmanship criteria, Color Harmony, asks for thoughtful palettes and rejects random RGB values.

**Should users control the palette?**
- If they should, Claude includes the sidebar's Colors block and adds color pickers, the control type that the skill names for palette colors.
- If the art uses fixed colors, Claude skips the block.
- If the art is monochrome, Claude skips it as well.

**Where does the Colors block go when it is included?**
It is third in the sidebar. The order runs Seed (fixed), Parameters (variable), Colors (optional and variable) and Actions (fixed). Actions holds the Regenerate, Reset and Download PNG buttons, which must work, as must the seed controls.

**What else is required of the controls?**
The skill lists sliders for numeric parameters such as particle count, noise scale and speed, real-time updates when a parameter changes, and a Reset button that brings back the defaults. It also requires that all parameters have UI controls.